**My Claude chat app runs long sessions. If I want answers in Spanish from start to finish, is it enough to ask once in the opening user message?**

Put the instruction in the system prompt instead. That is the most reliable place to name a response language, because an instruction there stays stable across every turn of the conversation. When no language is stated, Claude infers one from the conversation. For a production application, state the target language explicitly. With the Claude Messages API, that means passing a `system` value such as `"Always respond in Spanish, regardless of the language the user writes in."` on the request. The approach works with Claude Opus 5.6 and the other Claude models, since multilingual support is available on every model.